Inter-rater reliability of 98-99% was reached at one large health system where more than 22,000 surgical cases a year, from 14 hospitals, went through a platform that uses Claude. In clinical data abstraction, which converts patient records into data for clinical registries, inter-rater reliability is the industry's standard accuracy measure. Anthropic reported these numbers on April 8, 2026, and the platform was Carta Healthcare's Lighthouse.